The `ZoomVideo` module of the Zoom Video SDK for Web has four static helpers for devices, preview and assets. `createLocalVideoTrack(id?)` and `createLocalAudioTrack(id?)` create local tracks for preview and return a `LocalVideoTrack` and a `LocalAudioTrack`. `getDevices(skip?)` enumerates media devices and returns `Promise<MediaDeviceInfo[]>`, while `preloadDependentAssets(path?)` preloads SDK assets. A question mark marks a parameter as optional.

```typescript
const devices = await ZoomVideo.getDevices();         // MediaDeviceInfo[]
const videoTrack = ZoomVideo.createLocalVideoTrack(); // LocalVideoTrack
const audioTrack = ZoomVideo.createLocalAudioTrack(); // LocalAudioTrack
ZoomVideo.preloadDependentAssets();                   // void
```